A solo litigator working late wants every point in his draft to sound forceful. He asks why a drafting tool would mark one of his points as shaky instead of polishing it.

The brief-section-drafter skill in Anthropic's claude-for-legal GitHub repository gives two reasons for flagging weak arguments. First, asserting a weak argument without flagging it erodes the lawyer's credibility with the tribunal, the court or panel hearing the case. Second, it creates a candor problem under MR 3.1, the rule the skill cites as requiring a lawyer to have a basis in law and fact.

For these reasons the skill tells Claude to say so when the law is against the client. Its stated aim is that "The draft should make the lawyer smarter, not confident about a bad position." The litigator learns where the point is weak before he decides whether to keep it.